`offline_access` in `scope` is a pitfall in connector sign-up with Claude (beta). If your authorization server includes it in the sign-in request that it sends to `auth.claude.com`, the new sign-in can end the refresh token that your product already holds for that person. Omit it in this flow. A product that needs a refresh token asks for one at another moment: when the person signs in from the product itself.